Lift-pass prices, rental gear and lesson details for a ski resort's support chat all sit in one long Python string, so when an answer goes wrong nobody can tell which paragraph to fix. Anthropic's example of a Claude support chatbot for a car insurer, written in Python for Claude Opus 5.6, avoids this by giving each product its own constant in `config.py`. `STATIC_CAR_INSURANCE` holds the car coverages, `STATIC_ELECTRIC_CAR_INSURANCE` holds the electric-vehicle ones, and each string wraps its text in `<static_context>` XML tags. Static context here means fixed reference information. Writing a prompt in parts makes debugging easier, because each part can be adjusted more quickly. The resort can follow the same pattern:

```python
STATIC_LIFT_PASSES = """
<static_context>
Lift passes: full-day, half-day and season passes.
</static_context>
"""

STATIC_RENTALS = """
<static_context>
Rentals: skis, snowboards, boots and helmets.
</static_context>
"""
```